Before giving a second team read access to their Terraform state, the makers of a pub-quiz app list what their question-writing agent is configured with: a system prompt, custom tool schemas, memory documents full of upcoming answers, a token for a scoring server, and a GitHub repository token on the deployment. Which of these can the other team read?

With the Anthropic Terraform provider, which is in beta, the Managed Agents values split into two groups:

* **In state, in plain text:** agent system prompts, custom tool schemas, memory content, and skill files written as `content`.
* **Kept out of state:** vault credential secrets and the deployment's GitHub repository token.

The second group stays out because those are write-only arguments, which Terraform sends to the API but never stores in state or plans. The other team would see the quiz answers but neither token, and marking the answers as sensitive wouldn't remove them from state.